Half-lives of 2.0 h for 7 kDa ecallantide and 4–6 h for 17 kDa anakinra illustrate how fast unmodified small proteins leave the body, on a scale of minutes to hours. The kidney filters proteins much smaller than 67 kDa albumin, and the practical boundary lies near 30–50 kDa. Format determines half-life (Fc fusion, albumin binding, PEG/PAS/XTEN), and non-antibody proteins have no validated model that predicts pharmacokinetics from sequence. These points come from the thresholds reference of the binder-gauntlet skill.